Etsy buyers sometimes ask where an order is, when it ships or whether it has been lost. A seller who receives such a delivery question, or who wants a reply about a late parcel, can use a skill in the Order Management for Etsy plugin for Claude that bases its answer on the real order status. The skill's name is where-is-my-order.